**Recipe: one rubric file shared by many sessions (Claude Managed Agents beta, Python SDK)**

**Problem.** Several sessions must build valuation models to the same standard, and you want a single copy of the grading criteria.

**Solution.** In Managed Agents, an *outcome* is a task paired with a rubric that a grader scores the work against. Upload the Markdown rubric once, then point each outcome at the file.

```python
rubric = client.files.upload(...)  # once, reused across sessions

session = client.beta.sessions.create(
    agent=AGENT_ID,
    environment_id=ENVIRONMENT_ID,
    async_tools={"type": "enabled"},
    title="Financial analysis on Costco",
)

client.beta.sessions.events.send(
    session_id=session.id,
    events=[
        {
            "type": "user.define_outcome",
            "description": "Build a DCF model for Costco in .xlsx",
            "rubric": {"type": "file", "file_id": rubric.id},
            "max_iterations": 5,
        }
    ],
)
```

**Discussion.** The session created here is an ordinary one. `sessions.create()` has no outcome field, so the outcome travels as an event, in this case through a second call.

The `rubric` value has two permitted shapes. The file shape above suits criteria that many sessions share. For criteria written for one job, skip the upload and pass the Markdown inline as `{"type": "text", "content": RUBRIC_MD}`.

No header appears in the code because none is needed. The SDK attaches the `managed-agents-2026-04-01` beta header to every `client.beta.sessions.*` call automatically, and outcomes require nothing beyond it.

After the send, watch the session's event stream. The `user.define_outcome` event is echoed there with two values that the server assigned: `outcome_id` and `processed_at`.